**Briefing: what an agent must leave out of an OpenShell policy proposal**

The self-hosted sandboxes example in anthropics/claude-quickstarts includes `policy_advisor.md`, an unmodified copy of NVIDIA OpenShell's policy advisor guide from v0.1.2. It directs an agent to request the smallest rule that unblocks its task. A proposal is JSON with an `intent_summary` string and an `operations` array of `addRule` entries. Each entry carries a `ruleName` and a `rule` made of `name`, `endpoints` and `binaries`, where a binary is given by its `path`. The guide's limits apply to what goes in those fields.

**Hosts.** Wildcards such as `**` or `*.com` are not to be proposed. Link-local ranges (`169.254.0.0/16`, `fe80::/10`) and known metadata hostnames such as `metadata.google.internal` must never be proposed either. Cloud metadata endpoints like `169.254.169.254` hand out credentials no matter what the sandbox holds, and the gateway's prover reports such a proposal as `link_local_reach`.

**Access level.** One denied REST request does not justify `access: full`.

**Transport.** The agent does not propose `protocol: tcp` or `tls: skip`. When native TCP or a raw TLS tunnel is required, it asks an administrator to add that access explicitly.

**Paths.** Query strings, tokens, credentials and secret values stay out of them.

**Uncertainty.** Doubt about what the task needs is written into `intent_summary`, and the rule is not widened to cover it.

**Git.** If pushing with `git` fails, the cause lies on an L4 or protocol-specific path distinct from GitHub REST API access, so it gets a proposal of its own.